**What root-cause-capa fills in on the 8D**

The root-cause-capa skill in Anthropic's Claude for Manufacturing plugin produces the 8D, the corrective action report with sections D1 to D8, whenever it is not blocked by a missing requirement or an unapproved nonconformance report. That holds with thin evidence, an unresolved tie or a request to "fill it in completely". D1 to D5 and D7 are populated from the evidence, and D4 keeps its ranking and uncertainty. D6 and D8 remain empty structured placeholders, because they need a real-world outcome and a human signature, and a pre-filled D6 is a false record of verification.